**Dynamic workflows in Claude Code: when they fit**

A dynamic workflow is a JavaScript script that orchestrates many subagents at once in Claude Code. It suits two kinds of job best: a task larger than one agent can hold in context, and a task where the same step must run across many items. You do not write the script. You describe the job in a prompt, for instance one that opens with "use a workflow to ...", and Claude both writes and runs the workflow. On the Pro plan, the feature has to be turned on from the Dynamic workflows row in `/config`.